**Reading an environment definition line by line (Claude Managed Agents, Ruby)**

The short program below creates an environment, one of the resources that a Managed Agents session refers to by ID. It needs the `anthropic` gem, which `gem install anthropic` provides.

```ruby
require "anthropic"

client = Anthropic::Client.new

environment = client.beta.environments.create(
  name: "my-dev-env",
  config: {
    type: "cloud",
    networking: {type: "limited", allow_package_managers: true, allow_mcp_servers: true}
  }
)
puts "Environment ID: #{environment.id}" # env_...
```

`require "anthropic"` loads the SDK, and `Anthropic::Client.new` builds the client. The path `client.beta.environments` shows where Managed Agents lives in this gem: environments share the `client.beta` namespace with `client.beta.agents` and `client.beta.sessions`.

Two arguments go into `create`. The first, `name`, labels the environment. The second, `config`, is a hash whose `type: "cloud"` makes this a cloud environment.

Network access is decided one level down, in the `networking` hash inside `config`. Here `type: "limited"` chooses limited networking. The flag `allow_package_managers: true` then permits package managers, and `allow_mcp_servers: true` permits MCP servers.

The final line prints the identifier of the new environment, which begins with `env_`. That value is what `client.beta.sessions.create` later receives as `environment_id`.

Whether to run this program at all is a separate question. Calling `client.beta.environments.create` from Ruby, like calling `client.beta.agents.create`, is intended for situations in which resources have to be provisioned programmatically. When an environment can be described ahead of time, the recommended route is to write its definition as a version-controlled file and sync it with the `ant apply` CLI command.